**Setup token** is one of the three certificate options for an MCP tunnel in Claude Enterprise. It brings two certificate tasks:

| Credential | Expiry date | Action before expiry |
| --- | --- | --- |
| Certificate authority (CA) created by setup | On the tunnel's page in claude.ai | Replace the CA |
| Server certificate | In your install | Check that renewal runs |

Requests through the tunnel fail if either one expires, so set a reminder for both.